**Which error should my code watch for to detect that a customer's Claude billing link is gone?** *Building the "please reconnect" banner.*

Watch for `user_profile_billing_not_authorized`. Once a customer's Claude Platform OAuth (beta) connection ends, the Claude API refuses requests that bill that customer with this error. The connection's tokens stop working as well.

Allow for one exception if some customers linked under `org:billing_attribution`, the deprecated scope that `billing:attribution` replaces. An access token from a connection approved with that scope might work until it expires, even though the connection has ended. For those customers, a token that still works isn't proof that the link is active.